Kenji administers the tools for a company that sells packaging in several regions. A rep tells him that she can open a certain customer in the customer relationship management (CRM) system herself, yet Claude finds nothing about that customer when asked in the channel.

The Claude in question is Claude Tag, added to the channel as @Claude. Claude Tag sees only the CRM data that the login connected by the admin can see. If the login that Kenji connected has no view of that customer, Claude Tag has none either, even though the rep can open the record. Kenji therefore checks the CRM connection to that channel and looks at which data the connected login can see.